By the time the one-star reviews appeared, a candle maker's shipping trouble was already weeks old. She sells through Shopify and wants some warning next time, before strangers read about the problem.

The review-reputation skill in Anthropic's Small Business plugin treats Shopify order patterns as an early reading of sentiment, meaning how customers feel about the business. Its reasoning is that "Behavior leads reviews by weeks," and that reading behavior early is the only chance to fix something before it becomes public.

In practice the skill has Claude look through the order data for fulfillment time drifting up, repeat refunds against one product or date range, rising partial or split shipments, and first-order customers who never came back. Claude is to report what the data shows and nothing beyond it. For the candle maker, a climbing fulfillment time is something she can act on while her review page is still calm.